# Troubleshooting keys and limits in the Rust MCP client

These entries cover the Rust chatbot client from the Model Context Protocol (MCP) "Build an MCP client" tutorial, docs version 2026-07-28. The client connects to an MCP server and sends queries to `claude-haiku-5-5` through the Anthropic Messages API.

**The client has no API key to use.** It needs an Anthropic API key, which you get from the Claude Console. Save it under the name `ANTHROPIC_API_KEY`:

```bash
echo "ANTHROPIC_API_KEY=your-api-key-goes-here" > .env
```

**The machine has no `.env` file.** The file is not mandatory. The client reads `.env` when it is present, and a key exported as `ANTHROPIC_API_KEY` in the shell serves equally well.

**Git offers to commit `.env`.** The key must stay secure, so exclude the file that holds it:

```bash
echo ".env" >> .gitignore
```

**Replies have little room after you lowered `MAX_TOKENS`.** `claude-haiku-5-5` may think before answering, and `max_tokens` is a single cap over the thinking and the reply. Tokens spent on thinking count against the same limit as the answer. The client's value leaves space for both:

```rust
const MAX_TOKENS: u32 = 10000;
```

**A query will not go past ten rounds of tool calls.** This is the intended bound. One query may take at most `MAX_TOOL_TURNS` rounds of tool calls:

```rust
const MAX_TOOL_TURNS: usize = 10;
```